To stop Claude from typing commands into the user's own shell in the Code tab of Claude Desktop on Claude for Government, an administrator turns off the **Terminal panel tools** card on the Config page. Commands typed that way run unsandboxed as the user (in PowerShell on Windows), each approved by the user by default. On macOS and Linux with Claude Desktop 4.23118.0 or later, local sessions get these terminal tools only when both **Allowed network hosts** and **Allowed workspace folders** leave access unrestricted.